An irrigation planner for small farms lets Claude call a tool (a function that the Ruby app describes in `tools:`) to schedule watering. Its developer is building a debug panel and needs to see what passes through a streamed response at the level of individual events, which printing the text does not show.

In the Anthropic Ruby SDK, `stream.each` provides that view. On a new stream created with `tools:`, it yields two kinds of events: the raw events and the SDK's helper events. `event.is_a?(...)` filters them by class. Here `tools` holds the app's tool definitions.

```ruby
stream = client.messages.stream(
  model: :"claude-opus-5-6",
  max_tokens: 64000,
  tools: tools,
  messages: [{ role: "user", content: "Schedule watering for the north field" }]
)

stream.each do |event|
  puts event.class
  print(event.partial_json) if event.is_a?(Anthropic::Streaming::InputJsonEvent)
end
```

The filtered class carries fragments of tool input.